Kwame teaches corporate first-aid courses and has three hot prospects, a crowded week, and no patience for meetings that appear on his calendar unasked.

In Anthropic's small-business plugin, the lead-triage skill follows its ranking with an offer: *"Propose call slots for any of these?"* If Kwame accepts, Claude checks Calendar for open 30-minute windows in the next two business days and avoids slots with existing events within ±15 minutes. It proposes two options per lead, so his three prospects get two each.

The skill tells Claude never to create calendar events without explicit owner approval, so the slots remain proposals until Kwame says otherwise. If Calendar is unavailable, Claude asks him for two or three windows he can offer and uses those instead of inventing times.